**Our Claude Approvals policy relaxes review based on a classifier's answer. What's the risk, and how do I cap it?**

A pull request author's text can steer a classifier's answer. Where a rule's `if`, an override's `if`, or a `reuse` condition (which keeps seats after a push) reads that answer, steering can lower what the pull request needs. Add this rule to a root policy file that you enforce, and require the **Claude Approvals** check in GitHub:

```yaml
# .claude/approvals.yml
version: 1
rules:
  - purpose: "A change takes one person who isn't an author."
    paths: ["**"]
    nested: inherit
    verdict:
      claude: comments
      seats: [{ count: 1, from: [humans, "!pr/authors"] }]
    advisory: [claude/code_review]
```

It has no `if` or `override`, so no classifier's answer changes it. A machine user can still fill the seat, and on a fork's pull request Approvals can miss who pushed. The rule can replace organization policy rules that lack `nested: inherit`.